**Asking your own question about a pull request**

Some approval decisions rest on a judgment that file paths and pull request facts, such as the number of changed lines, can't express. How risky a change is to ship is one example. In Claude Approvals (public beta, Team and Enterprise plans), you can put that judgment into a question of your own and have a Claude model answer it. This is called a custom classifier. Before merging one, run it as a test against past pull requests to see whether its answers are the ones you expect.